**API tracing shows the agent, but not the slicer runs**

A 3D-printing farm has a Claude Managed Agents session prepare print files in a self-hosted sandbox. API tracing shows the session's model requests, but the slicing and validation tools are absent.

In a self-hosted sandbox, your sandbox runs the tools, so tool spans come from the Anthropic SDK and not from the Claude API. The environment worker in the Python, TypeScript, and Go SDKs emits them once two things are done:

1. Set up SDK tracing in the process that runs the worker. Install or upgrade the SDK, register an OpenTelemetry tracer provider (the object that creates spans and hands them to an exporter), point an OTLP exporter at your observability platform, and configure the options you need.
2. Allow network traffic from the sandbox to that platform or to your OpenTelemetry Collector.